The x64 VC++ runtime list for a Zoom Meeting SDK Windows app, as given in the Zoom plugin's deployment guide in Anthropic's knowledge-work-plugins repository, names the Microsoft Visual C++ DLLs to copy next to the SDK DLLs. It starts with the eight files below, continues with a set of `api-ms-win-core-*` DLLs and a set of `api-ms-win-crt-*` DLLs, and ends with `ucrtbase.dll`.

```
concrt140.dll
msvcp140.dll
msvcp140_1.dll
msvcp140_2.dll
msvcp140_codecvt_ids.dll
vccorlib140.dll
vcruntime140.dll
vcruntime140_1.dll
```